**When our history no longer matches Claude's earlier thinking blocks, can we have the API discard those blocks instead of returning a 400?**

Yes, the Claude API's `prefix_mismatch_behavior` makes that choice. On models with preserved thinking, such as Claude Sonnet 5.5, a thinking block fails the prefix check when `system`, `tools` or a message before it has changed. `prefix_mismatch_behavior` selects one of two outcomes for such a request: it gets a 400 error, or the API drops the failing thinking blocks.

Dropping thinking has a cost, so don't treat it as a free way around the check. Code that only adds to a conversation avoids the mismatch. To see which blocks were dropped or let through, read `input_transformations` in the response.